**How to finish linking a cloud account in the Verification Portal**

These steps pick up after your cloud admin has run the verification setup and you have clicked **I've granted access** in Anthropic's Verification Portal. They apply to AWS accounts, Google Cloud projects, and Azure subscriptions, except where a step names specific clouds.

1. **Answer the use question if it appears.** For an AWS account or a Google Cloud project, the portal can ask you to pick **Internal use** or **Customer use**.
2. **Click Verify.** Verification checks for exactly the setup that the portal showed you.
3. **Complete the prompts.** Once the portal reports that the account is linked, work through any remaining prompts and click **Done**.
4. **Read the status.** **Done** takes you to the account's page, which should show **Linked**. Any other status, or an error, has its fix in the linked cloud accounts troubleshooting guide.
5. **Look for the right identifier.** You typed a project ID to link a Google Cloud project, but the portal shows the project under its project number.

Depending on why you linked, one task can remain after the status reads **Linked**:

* If the AWS account or Google Cloud project is meant for the Cyber Verification Program, turn on program access for the linked account.
* If you linked in order to send user profile IDs, let your Anthropic account team know which accounts or projects are now linked.